Marisa builds test automation for a furniture retailer, and one check needs a price slider's handle pulled from one spot to another. She already holds an element reference for the handle and wonders whether she can drag from it.

She cannot. In the browser toolset of the Claude API's beta Messages endpoint, the `left_click_drag` action presses at `from`, drags to `target` and releases. Its input type, `BetaBrowserLeftClickDragInput`, requires both points to be coordinate targets (`BetaBrowserCoordinateTarget`), meaning positions in viewport pixels. An element reference such as "ref_7", returned by an earlier `read_page` or `find` result, is not accepted at either end.

An input for her slider, with example positions, looks like this:

```json
{
  "from": {"type": "coordinate", "x": 120, "y": 410},
  "target": {"type": "coordinate", "x": 300, "y": 410}
}
```